The Source column is mandatory on every bid comparison table built by the supplier-quote-request skill in Claude for Manufacturing. It names each bid's file and page, sheet or email. The skill's example of a proper entry is `bid_example-finishing_2026-10-22.txt`, and a general phrase like "the bid files" is not acceptable. The stated reason is that "a figure a buyer cannot trace back is one they will re-key."